No special event types mark an extended MCP call in Claude Managed Agents (beta, with async tools). A developer sees what any MCP tool call produces, and `agent.mcp_tool_result` comes at the end of the call. In between, whatever progress the MCP server reports is hidden from the agent, and the wait counts toward runtime because the thread remains `running`. All of this describes an MCP Task, a call that can outlast the usual MCP tool time limit.